**Q: Claude Code is sitting there saying it's waiting for a response and will retry. Should I worry?**

Not at first. The message `Waiting for API response · will retry in` is part of Claude Code's automatic retries. Claude Code calls the Claude API for model responses, and this line tells you that it is still waiting on one and intends to try again on its own.

Your reading should change if the message persists. At that point, treat it as a network problem and troubleshoot it as you would Claude Code's other network errors. This holds for the CLI, the Desktop app and cloud sessions, all of which wrap the same Claude Code CLI.